Claude Cowork, the Anthropic product where users hand Claude tasks to complete across their connected tools, is used mostly for work other than coding. In its July 7, 2026 announcement, Anthropic reported that when it looked at how people use Cowork, more than 90% of the usage was not software development, and most of it was everyday knowledge work.